# One saved note, step by step, in Claude Managed Agents

This trace follows a single write to a memory store (beta), a collection of text documents that outlasts a Managed Agents session. The session runs in a cloud environment and has a store named "Garden Log" attached with `read_write` access. Amazon Bedrock works differently: the agent there uses memory tools run by the service, and no directory is mounted.

1. **A directory appears.** The display name is lowercased and each run of non-alphanumeric characters becomes one hyphen, so the store mounts at `/mnt/memory/garden-log/`.
2. **The agent writes a file.** It uses the standard agent toolset, which must be enabled on the agent. A file aimed at `/mnt/memory/notes.md` would fail, because the parent `/mnt/memory/` is read-only and only a store's own mount path accepts writes.
3. **The event stream records it.** The write shows up as ordinary `agent.tool_use` and `agent.tool_result` events for whichever tool touched the mount.
4. **The store is updated.** The change persists as an immutable memory version attributed to this session, and other sessions sharing the store stay in sync. On a self-hosted sandbox the directory is a local copy, so this step waits for the worker's next sync.
5. **A developer checks the result.** The API exposes the store directly for review or correction. In Python:

```python
page = client.beta.memory_stores.memories.list(
    store.id,
    path_prefix="/beds/",
)
for item in page.data:
    print(item.type, item.path)
```

Items arrive in a stable, server-defined order. The prefix needs its trailing `/` and matches whole segments, so `/beds-old/kale.md` is left out. With `depth` omitted or `0`, everything below `/beds/` is listed. A `depth` of `1` returns only immediate children, and any other value gets a `400` error.